Safety issue reports are emails to Anthropic describing a safety problem in Claude models. Anthropic welcomes them because they help it enhance the safety and harmlessness of its models. The same channel also accepts the opposite complaint: cases where Anthropic's safety mechanisms cause user experience issues. Whichever kind is being reported, the message should contain enough detail for Anthropic to replicate the issue.